The control panel for a lab's robotic pipette shows the technician one proposed action at a time, yet some replies from Claude Opus 5.6 contain three actions at once. That is parallel tool use, which is on by default in the Claude Messages API: the model might call several tools in a single response, and the response then holds several `tool_use` blocks, one per call. The switch to turn it off is `disable_parallel_tool_use: true`, which belongs inside `tool_choice` rather than at the top level of the request:

```json
{
  "tool_choice": { "type": "auto", "disable_parallel_tool_use": true }
}
```

With the `auto` type, Claude Opus 5.6 then calls at most one tool in each response. "At most one" includes zero, because `auto` leaves the model to determine whether to call a tool, so the panel still handles replies that have no `tool_use` block.